**Which request parameter enables orchestration mode on the Claude API? I can't find one in the Python SDK.**

None exists, because the mode is not an API parameter. The orchestration mode example assembles it from documented features. Mid-conversation system messages carry the mode reminders, on the models and platforms that support them. Effort uses a level the API accepts, with no hidden level above the documented ones; the example sends `output_config={"effort": EFFORT}` with `EFFORT = "xhigh"` at the top level of each request, which needs no beta header. Tool use covers defining tools and handling tool calls and results, including the Workflow tool that launches parallel subagents. The example also uses the Anthropic-defined bash tool, which it runs locally with no sandbox.